**My understanding is that writes in the Conviso MCP Server work two ways, a general mechanism and some ready-made shortcuts. Is that right?**

Yes. The Conviso MCP Server, the Claude marketplace plugin that exposes the Conviso Platform to MCP clients, splits its write tools into two forms. One is a generic mutation engine, the general route for making changes, which has three operations: list, describe and execute. That engine is allowlisted, so it is limited to permitted mutations. The other form is a set of curated shortcuts for the most common writes, such as changing an issue's status or creating a ticket. Both forms sit alongside the server's read tools for Conviso Platform data.